A code review bot has always capped Claude's reasoning at a fixed number of tokens. Its developer moved it from Claude Opus 4.6 to Claude Opus 4.7, and every request from the PHP worker now fails with HTTP 400.

The cause is the fixed-budget form of extended thinking, written in the Anthropic PHP SDK as `['type' => 'enabled', 'budgetTokens' => N]`. That form is removed on Fable and Mythos 5, 5.1 and 5.2, Opus 4.7 and later, and Sonnet 5 and later; sending it to those models returns a 400. On Opus 4.6 and Sonnet 4.6 it is deprecated rather than removed, and code for those two models should move off it as well.

The replacement is adaptive thinking, in which Claude decides when and how much to think. The bot's `thinking:` argument becomes:

```php
thinking: ['type' => 'adaptive'],
```